**Q: Annotations in a PDF from JavaScript: which call, which fields?**

Call `await page.getAnnotations()` on each page with pdfjs-dist, the package for Mozilla's PDF.js library. This is the approach given for extracting annotations and forms in the pdf skill's REFERENCE.md in Anthropic's anthropics/skills repository. Three fields are read from each annotation: `annotation.subtype` holds its type, `annotation.contents` holds its content, and `annotation.rect` holds its coordinates. The example opens `annotated.pdf`, visits every page from 1 to `pdf.numPages`, and logs those fields, passing the coordinates through `JSON.stringify`.

```javascript
const pdf = await pdfjsLib.getDocument('annotated.pdf').promise;

for (let i = 1; i <= pdf.numPages; i++) {
    const page = await pdf.getPage(i);
    const annotations = await page.getAnnotations();

    annotations.forEach(annotation => {
        console.log(`Annotation type: ${annotation.subtype}`);
        console.log(`Content: ${annotation.contents}`);
        console.log(`Coordinates: ${JSON.stringify(annotation.rect)}`);
    });
}
```